**Q: My MCP App returns a handful of venues and I want people to flip through them right in the Claude chat. Which layout is meant for that?**

Use an inline carousel. It's the MCP App display mode that shows items side by side in the Claude conversation, and users swipe or scroll horizontally to explore the options. Location and venue options are one of its intended uses. The others are product listings or search results, media galleries, and any set of comparable items. It differs from the inline card, which is a single compact component for things like status updates, confirmations, and quick actions. Plan for 3-8 venues so that the carousel stays scannable.